A nurse with a week of leave booked on the coast wanted to fit in some surfing. She needed to know which beaches to try, which days looked good, and who could give her a lesson. She already used Claude for planning, so she looked for an add-on in the Claude marketplace.

The plugin that fits is Supersurf. Its listing describes it in one line: "Where and when to surf: forecasts, tides, spots and surf schools." That line covers each of her questions. Spots tell her where to go, forecasts and tides tell her when, and surf schools tell her where to learn.

Supersurf is made by a developer named "system operator", and the marketplace files it under two categories, Travel and Trips. She can find it at claude.com/marketplace/plugins/supersurf and install it from the "Add to Claude" link on that page.